Oyelaran has just spun up a fresh Debian virtual machine and wants to install Claude Code through apt. The first preparation step stops with `command not found`, because the minimal system is missing tools he takes for granted elsewhere.

Setting up the Claude Code apt repository on Debian or Ubuntu begins with its signing key, which is downloaded with `curl` and verified with `gpg`. Fresh installations may not include either. If one of them reports `command not found`, install both:

```bash
sudo apt install curl gnupg
```

Next he creates a directory to hold the key and downloads the key into it:

```bash
sudo install -d -m 0755 /etc/apt/keyrings
sudo curl -fsSL https://downloads.claude.ai/keys/claude-code.asc \
  -o /etc/apt/keyrings/claude-code.asc
```

With the file at `/etc/apt/keyrings/claude-code.asc`, Oyelaran should verify it with `gpg` before trusting it and registering the repository.